**`/invite @Claude` for your own channel**

`/invite @Claude` is the Slack command that adds Claude to a channel. To set up your own channel for Claude Tag (Claude in Slack), create a Slack channel and run it there:

```text
/invite @Claude
```

Make the channel public unless the work needs to be private, so that teammates can find the work and join it. The choice doesn't affect whether the channel has memory: a public channel and a private one each keep their own.